Before moving an application onto Azure-native endpoints for Claude, check whether it depends on the Message Batches API, the Models API, the Compliance API, the Admin API, Claude Managed Agents or the advisor tool. None of these six is supported by Claude in Microsoft Foundry under either hosting option (hosted on Azure or hosted on Anthropic), although most other Claude features are.